**Q: I'm new to Claude plugins. In Pagespool's Sankey Diagram Maker there's an item called `sankey-diagram-maker`. What sort of request is it meant for?**

Its description covers requests where a person wants to see where something comes from and where it goes. The result it names is either a Sankey diagram, in which bands are as wide as the amounts they stand for, or a flow chart of amounts. One example in the description is a household budget, traced from income to spending. A request to see how your household income divides across what you spend would match that example. The `sankey-diagram-maker` component is one of two included in the plugin's Claude marketplace listing, alongside Pagespool for D3.